**No need to copy keys out of the cluster**

A wedding-seating planner moves to a freshly built EKS cluster. The developer expects to export the cluster's public keys by hand and to reuse the old cluster's registration so that pods can keep calling the Claude API.

Neither step is right for Workload Identity Federation (WIF), which exchanges a pod's projected token for an Anthropic token. Each EKS cluster has a unique OIDC issuer, so each cluster gets its own federation issuer, the resource that registers that URL with Anthropic. EKS issuers expose a public JWKS endpoint, so discovery mode fits:

```json
{
  "name": "seating-eks-new",
  "issuer_url": "https://oidc.eks.us-west-2.amazonaws.com/id/6FA42E7BFDE8549CB...",
  "jwks": { "type": "discovery" }
}
```

The `issuer_url` must be identical to the token's `iss` claim. This command prints the value to register:

```bash
aws eks describe-cluster \
  --name <cluster-name> \
  --query "cluster.identity.oidc.issuer" \
  --output text
```